**A remote Mac reaches local devices in a terminal but not from Claude Desktop**

Here is a mismatch to recognize. You log in to a Mac with `ssh` in a terminal, run a command that contacts another device on the Mac's local network, and it works. Then the identical command fails inside a Claude Desktop SSH session on that Mac. With a macOS remote machine, macOS itself can cut the session off from the local network, and the failure shows up as `No route to host`.